A person or a Claude Code agent that wants to operate the whole QuickDesign stack (quickdesign.io) from a terminal uses the npm package @quickdesign/cli. Documentation for it appears among the community-contributed plugins in anthropics/claude-plugins-community, under `quickdesign/README.md`. Anthropic has deprecated that marketplace mirror, and its notice warns that plugins installed from it may stop loading and asks users to install them again from claude.ai/plugins.